`response`, `text_block` and `assessment` are the three variables that carry a request through Anthropic's Python content moderation examples for the Claude API. The first holds the reply to `assessment_prompt`, the moderation prompt, sent to `claude-haiku-4-5-20251001`, a Haiku model used for lower costs. The second is the first content block whose type is `"text"`. The third is that block's text parsed as JSON.

```python
client = anthropic.Anthropic()

response = client.messages.create(
    model="claude-haiku-4-5-20251001",
    max_tokens=200,
    messages=[{"role": "user", "content": assessment_prompt}],
)
text_block = next(block for block in response.content if block.type == "text")
assessment = json.loads(text_block.text)
```